**Auditing `.rbs` files for the Ruby v2 upgrade: what should I look for?**

*We describe our Claude client code in RBS. Which message types deserve a second look?*

Two names. First, `Anthropic::MessageParam`: in Ruby SDK v2, for API version `2026-10-21`, a value with that RBS type has no `role` or `content`. Replace it with the alias `Anthropic::Models::message_param`, or `Anthropic::Models::Beta::beta_message_param` for beta messages. Second, existing uses of that alias, because its meaning changed. It used to be the hash form of a message and is now the union of the three role classes (user, assistant, and system), so a signature that relied on it to describe a hash needs review.